`include_archived` is an optional Boolean argument of `anthropic_beta_bedrock_agents`, a data source in the Anthropic Terraform provider (public beta) that lists agents. Setting it to true includes archived agents in the results. Its default is false, which means a configuration that omits the argument does not get archived agents in `items`.

```hcl
data "anthropic_beta_bedrock_agents" "with_archived" {
  include_archived = true
}
```